**When you want to watch the first steps**

Aiko, a game developer, has a physics glitch and three competing theories about its cause. She is about to hand it off to run in the background, but catches herself thinking, "I'll need to see how this goes first."

That thought is a signal to consider a local Claude Code session instead of a cloud session. A cloud session runs on cloud infrastructure, where Claude works independently on a GitHub repository and delivers a pull request; it suits well-defined tasks. A local session runs in Claude Desktop, the terminal, or an IDE, and it gives immediate feedback with lower latency.

Working locally, Aiko can watch Claude in real time, stop or redirect it if something goes wrong early, and refine her request as she learns which theory holds. Any uncommitted work stays in place too, with no need to push it.